A finance controller has been sent plenty of chart screenshots, and they frustrate him because a picture can only be looked at. When a colleague suggests asking Claude for charts of company data, he assumes he will get more pictures.

Sisense MCP, the connector between Claude and Sisense analytics, works differently. Its charts and dashboards render as live Sisense visualizations in the conversation. They use the same engine as his company's Sisense dashboards, so he can explore them instead of viewing a static image.

Rendering depends on one admin setting: `https://*.claudemcpcontent.com` must be in Sisense's CORS allowed origins. If it is missing, charts and dashboards don't render at all and users get text only.